Claude for Financial Advisors, according to Anthropic, frees advisor time by handling administrative tasks like meeting prep, follow-up drafts and pipeline review. Anthropic says that advisors can then spend more of their time serving clients. It also says practices can expand their customer base and offer more of the services those customers need, such as tax, estate, insurance and retirement planning.